How work flows, who writes the code, when documentation appears, and how incidents get handled are four points on which agent-driven development departs from the older process. The traditional software development lifecycle (SDLC) relies on sequential handoffs, humans coding everything, documentation as an afterthought and manual incident response. Its agentic counterpart has fluid agent flow, humans guiding while agents execute, documentation generated inline and agent-assisted remediation. Anthropic draws these four contrasts in its 2026 Agentic Coding Trends Report.